Nothing shows up in the outbound traffic logs when an antiques auction house tries to generate lot descriptions with Claude. The call fails inside the SDK, with a message that `fallbacks` isn't supported with the middleware.

The developer had copied a request that names backup models in the `fallbacks` parameter. The application's client, however, already carries client-side fallback, the beta SDK middleware that retries a refused request on models that the developer lists. The parameter and the middleware do the same job, so one request cannot use both. The SDK raises the error before sending anything, which explains the empty logs: the Claude API never received the request.

To clear the error, either delete `fallbacks` from the request and let the middleware retry, or send the request from a client that has no middleware.